The RBAC Groups API, part of the Claude API, is available to Claude Enterprise organizations only. One of its endpoints is Delete RBAC Group, a beta endpoint called with `DELETE /v1/organizations/rbac_groups/{rbac_group_id}`, and the Enterprise limit applies to it as it does to the rest of the RBAC Groups API. Even within Claude Enterprise, that endpoint cannot delete a group provisioned by an identity provider (source type `"scim"`) while a directory is connected.